Overnight, a university lab's meeting monitor lost its link to Zoom and stayed silent until a research assistant restarted it by hand. She wants it to recover by itself.

The WebSocket example in the Zoom plugin's guide "Retrieve Meeting Details and Subscribe to Events" (anthropics/knowledge-work-plugins) reconnects from its `close` handler after 5 seconds. It calls `connectWebSocket` again, and that function begins with `await getAccessToken()`, so every reconnection fetches an access token anew. The example also registers handlers for `open`, `message` and `error`, and the `message` handler parses incoming data with `JSON.parse` before passing it to the example's event-handling function.

```javascript
ws.on('open', () => {
  console.log('✅ WebSocket connection established');
});

ws.on('message', (data) => {
  const event = JSON.parse(data);
  handleWebSocketEvent(event);
});

ws.on('close', () => {
  console.log('❌ WebSocket connection closed. Reconnecting...');
  setTimeout(connectWebSocket, 5000);
});

ws.on('error', (error) => {
  console.error('WebSocket error:', error);
});
```

The `error` handler only logs.